**claude-sonnet-5 and the 20260318 tools in the `ant` CLI**

*Question:* I thought claude-sonnet-5 showed up in `ant` 1.14.0 on June 30. Am I off? I also need the 20260318 web fetch tool.

*Answer:* The date is right, but the version is one too high. Anthropic's `ant` CLI (anthropics/anthropic-cli) shipped both 1.13.0 and 1.14.0 on 2026-06-30, and it was 1.13.0 that added API support for the claude-sonnet-5 model. That release also added support for the 20260318 web fetch and support tools, so it meets your second need as well. Version 1.14.0 was a set of Managed Agents additions. For claude-sonnet-5 and the 20260318 tools, 1.13.0 is the release that introduced them.